You can run the Claude Cookbook's Python memory notebook (May 22, 2025) on a different Claude model without editing its code: set the `ANTHROPIC_MODEL` environment variable. The setup cell checks for it and overrides its own choice if it finds a value.

```python
import os

MODEL = "claude-sonnet-4-6"  # Can override via ANTHROPIC_MODEL env var
if os.getenv("ANTHROPIC_MODEL"):
    MODEL = os.getenv("ANTHROPIC_MODEL")
```

With nothing set, requests go to Claude Sonnet 4.6. The notebook refers to that model by an alias in order to receive automatic updates, and the alias is `claude-sonnet-4-6`.